An hour ago a security engineer removed a host from a research agent's permissions and merged the change. A session that started yesterday is still reaching that host, and she wants to know why.

In the openshell-policy quickstart (anthropics/claude-quickstarts), a change to a ceiling or a starting policy reaches new sandboxes only. The ceiling is the signed maximum of network access; the starting policy is `policy.yaml`. An NVIDIA OpenShell sandbox that already exists keeps its rules. It is checked at its session's next work item, and that check is against the ceiling, not against the new starting policy.

After narrowing either file, the sessions that were already running should be stopped:

```sh
agentpolicy stop --session sesn_... --reason "what happened"     # or --agent, --environment, --profile, --all
```